# Claude Console or API: choosing how to mark a customer for Enterprise Frontier Safeguards

A platform that offers Enterprise Frontier Safeguards (EFS) requests approval for a customer by creating a user profile and marking it as eligible. Both the Claude Console and the API can do this, and the questions below settle which to use.

**Does the customer buy API access from you?** If so, create the user profile with the API. The Console can't set `access_type` (`accessType` in Java and PHP, `AccessType` in C# and Go), which rules it out for creating this customer's profile.

**Is an Organization Admin doing the work by hand?** The Console suits that case. On the User profiles page, the admin follows **Add user profile** for a new profile. For a profile that already exists, the admin opens it and turns on **EFS eligible**. Check **Eligibility list version** before finishing: the newest version of Anthropic's eligibility list is preselected, so a match made against an older version requires selecting that older version.

**Is marking part of your own code?** Use the API. Create a user profile if the customer lacks one, and then mark it as eligible. The marking request is the same as for zero data retention (ZDR). A single request can also create and mark the profile together.

**Do you need to see the approval?** That takes the API, whichever way you marked the profile. Anthropic's decision usually comes within seconds, and it can be a decline. The Console labels a profile **Pending** or **Rejected** and has no indicator for an approved one, so retrieve the profile with `GET /v1/user_profiles/{id}` and read `programs.efs`.